**Questions and answers: Jeff Rubin's views on AI at Syracuse University**

These answers summarize what Rubin told Anthropic in a Claude Enterprise customer Q&A.

**Who is he?**
Rubin is Syracuse's Senior Vice President and first Chief Digital Officer, appointed two years before the interview, roughly three years after he began digital transformation work with the chancellor. He had taught there for 30 years. Enterprise security, applications, academic computing, research computing and the newest area, data and AI, report to him.

**Why is he optimistic when many educators worry?**
He said that talking with psychologists, education PhDs and people who have studied cognitive behavior revealed a real opportunity. He grants that real risks exist and that guidelines and guardrails are needed. An institution, he argued, can ignore AI or can prepare its students and teach its faculty to use it effectively. His reason for the second course: "AI is going to be a life skill. Not just a career skill."

**Why give Claude to everyone?**
Adoption alone was not the aim. Rubin wanted people equipped to use AI effectively, which required universal access, comparable to how Syracuse provides Microsoft Office.

**Why Anthropic?**
Model quality came first. Perhaps more important, he said, was mission alignment with higher education: Anthropic's high ethical standard, safety and values. He also said Anthropic treated the university as a partner rather than a customer from the start.

**What does he want classes to look like?**
Professors would lecture and then set a case study challenge drawn from the material. Claude would assess each student's response and give tailored feedback, and learning analytics would show the professor where students stand, a view that changes with each class.